**Q: How long do we have left on `claude-opus-4-5`? And does pinning the dated ID buy more time?**

Claude Opus 4.5 is deprecated and retires on Jan 22, 2027. The alias `claude-opus-4-5` and the full ID `claude-opus-4-5-20251101` both name that model, so pinning the dated ID doesn't extend anything. The Jan 22, 2027 date applies to the Claude API, Claude Platform on AWS, Claude Models on Google Cloud (Anthropic managed) and Microsoft Foundry. Amazon Bedrock and Claude Models on Google Cloud (Google managed) set their own schedules, so on those two platforms the date may differ. The suggested replacement is the current Opus, Claude Opus 5.6, whose ID is `claude-opus-5-6`.